**Client logger and the AWS credential provider chain in TypeScript**

The AWS credential provider chain, the mechanism that resolves AWS credentials, began receiving the SDK client's logger on 2026-06-30. This handoff was a Bedrock feature in Anthropic's TypeScript SDK repository. For the AWS SDK package at `packages/aws-sdk` in `anthropic-sdk-typescript`, the release that started passing the client logger along was version 0.6.0.